**Why the Messages API can reject a tool-calling conversation**

The Anthropic Messages API refuses a conversation in which the tools Claude asked for and the answers sent back do not match up. To avoid this, a Model Context Protocol (MCP) client sends Claude's assistant message back unchanged, thinking blocks included, and gathers the answers to all of that turn's requests into a single user message. The TypeScript "Build an MCP client" tutorial (MCP docs, 2026-07-28) links each answer to its request by id. The requests are `tool_use` blocks, and the answers are `tool_result` blocks whose `tool_use_id` names the request.